A team whose application still sends requests to `claude-fable-5` will at some point ask whether that model is still supported and how long Anthropic has committed to keeping it available. Claude Fable 5 is a legacy model, and Claude Fable 5.2 is the current Fable model, so the question is a practical one. Lifecycle status and retirement commitments are published for all Claude models together, Claude Fable 5 included, at platform.claude.com/docs/en/about-claude/model-deprecations, on the Claude Platform page titled "Model deprecations."